Greeting-card verses come out of a Go service that turns up the randomness for birthday poems and writes the opening words, "Roses are", on the model's behalf so that it continues from there. Both habits have to go before the service can call Claude Sonnet 5.6 (`claude-sonnet-5-6`) through the Messages API.

The randomness setting is a sampling parameter. Requests to Claude Sonnet 5.6 must omit all three of them: `temperature`, `top_p` and `top_k`. The head start is called prefill, an assistant turn placed last in the conversation. On Claude Sonnet 5.6, `messages` must not end that way. In the Go and C# SDKs the field is named `Messages`.

The rules are independent, and breaking either one can return a 400 error, so fixing only one leaves the service exposed. The developer deletes the sampling fields and ends the conversation on the user's turn.